Setting `type` to `"agent_with_overrides"` on the `agent` object of a session create request tells Claude Managed Agents (beta) to run that session with a modified copy of the agent's saved configuration. A session is an agent instance within an environment, and the changes belong to that instance alone. No new agent version is needed. The form suits short trials, such as running one session on a different model or giving one session a tool that the agent normally lacks.